**Getting a transcript without commentary**

A developer who wants only the extracted content from Claude can say so at the end of the prompt. In the Claude Cookbook's transcription examples with `claude-opus-5-5` and the Anthropic Python SDK, a Stack Overflow screenshot yielded bare code, handwritten notes yielded bare text, and an org chart yielded bare JSON. The matching prompts finished with "Only output the code.", "Only output the text and nothing else." and "Only output the JSON and nothing else." Each of these closing sentences is an output restriction, placed in the text block that accompanies the image.